**Worked Example: Duplicate Callbacks After a Rejoin**

A developer has built a web app on the Zoom Video SDK. The first join works, but after a user leaves and joins again, each participant event triggers its callback twice. Before starting a long debugging session, the developer opens the "Video SDK Web 5-Minute Preflight Runbook". It sits at `skills/video-sdk/web/RUNBOOK.md` in the video-sdk skill of the Zoom plugin, a Claude plugin for planning, building and debugging Zoom integrations that is found in the partner-built folder of Anthropic's knowledge-work-plugins repository. The runbook is intended for use ahead of deep debugging.

The developer runs the runbook's three quick probes. The first passes, because token issuance and the join flow succeed once from end to end. The second passes on the first join, where audio/video publish-subscribe operations finish with the expected callbacks. The third asks that leave/rejoin work without leaked listener or stream state, and it fails.

Next comes the lifecycle order. According to the runbook, the app initializes the SDK client/context and registers event listeners, then generates or fetches the session token from the backend, then joins and establishes media streams, and finally handles participant, media and control events while the session is active. The developer's app follows this order, but it registers listeners on every join and never removes them.

The runbook's cleanup step addresses that gap: leave or end the session, release helper and client resources, and remove listeners to avoid duplicate callbacks on rejoin. The developer adds the listener removal and repeats the third probe. Before deploying the update, the developer re-checks SDK version compatibility, as the same step directs.